When a proposed bug fix takes the wrong approach, a plain reply in the thread is enough to change it. The reply can come from any person in the thread, not only the one who asked first, and it doesn't have to tag Claude a second time. The revision lands in the pull request that Claude already opened. Steering by reply is part of Claude Tag, which puts Claude in a team's channel.